A back-end engineer reviewing a demo chat app looks for the database that holds old conversations and cannot find one. In the Chat SDK × Claude Managed Agents quickstart (`managed-agents/chat-sdk` in the anthropics/claude-quickstarts repository), there is none, because the server stores nothing.

The chat page uses `useChat`, and the `useChat` conversation ID is itself a Claude Managed Agents session ID. A session is the persistent server-side conversation that Managed Agents keeps. Everything else follows from that identity. The sidebar of conversations is the sessions API. When someone opens an earlier chat, its transcript replays from the session's event log. Compaction and prompt caching happen inside the session too, so the app's server does not manage them. The code that lists, creates and replays sessions for the sidebar is in `src/sessions.ts`.